**I was going to push `bubblewrap` and `socat` to our whole Linux fleet in one package run for Claude Desktop Code sessions. Any reason not to?**

Yes, stage it. As soon as a Linux device or SSH host has both packages, any user for whom `bubblewrap` can't start sees every sandboxed shell command fail. Installing both blindly can break Code sessions for those users.

The safer order is:

1. Install `bubblewrap` by itself.
2. Confirm that it starts for users who run sessions.
3. Add `socat` only when every check has passed.

Holding back `socat` has its own cost: until it's installed, shell commands on that machine run unsandboxed, unless a setting requires the sandbox.